Company name, enabled platforms, search depth and any known URLs or locations to check first are the inputs handed over when brand discovery is delegated in Tribe AI's Brand Voice plugin for Claude Cowork. The recipient is the discover-brand agent, which is launched through the Task tool. The instruction to launch it this way comes from the discover-brand skill.